`display_name`, `models` and the top-level `id` of an entry in Claude's Rate Limits API are all unsuitable as keys for a rate limit group. `group.display_name`, for example `Claude Sonnet 4.x`, is Anthropic's current label; it is for display only, might change, and appears only on `model_group` entries. `models` changes when Anthropic moves a model between groups. The entry's own `id` differs for each organization. The `id` inside `group` is the field that stays fixed.